Marisol runs a small repair shop for vintage sewing machines, and a customer told her that Claude had recently gained a way to design physical objects. She wanted to know when this had appeared, whether it was a finished product, and whether it was meant for someone with a personal account like hers.

The announcement she was looking for is a Claude changelog entry dated Dec 21, 2026, titled "Introducing Claude 3D Builds, now in beta." Anthropic published it under the product Claude and listed the account type as Individual. The entry labels the release as a beta, which answers her question about its stage. It describes Claude 3D Builds as a feature where a person describes an object they want to make and Claude designs a 3D model to refine, test, and build.